**Decision guide: checking a data need against the Apify listing**

Someone who wants web data in Claude can compare the need with what Apify's page in the Claude marketplace states. The page is at claude.com/marketplace/plugins/apify-connector.

**Step 1: Match the kind of site.** The listing says that Apify supplies structured data, that is, information arranged in a consistent format, from these kinds of sites:

- social media
- e-commerce
- search engines
- maps
- travel sites
- any other website

A person researching online shops falls under e-commerce, and one interested in a travel site falls under the travel category. A site outside the five named categories is still within the listing's claim, because the listing extends it to "any other website."

**Step 2: Match the kind of work.** The connector is offered for extracting data from websites by means of the thousands of scrapers, crawlers and automations on Apify Store. A scraper gathers information from pages, and a crawler travels between pages by their links.

**Step 3: Read the Tools list.** Only one tool is shown for the Apify connector, and its name is `readme`. No tool named for social media, maps or any other site category appears in that list, and the page does not explain the function of `readme`.

**Step 4: Add the connector.** If the need fits, the page's "Add to Claude" link, which opens in a new tab, is the way offered to add Apify to Claude.